`GET /api/v2/team` lists teams in the Datadog REST API; the path uses the singular `team`. Under it, `GET /api/v2/team/{id}/memberships` returns the membership of one team. `GET /api/v2/roles` returns RBAC (role-based access control) roles. The endpoint reference in the `datadog-api` skill of Anthropic's claude-tag-plugins repository groups these calls with the user endpoints under Users & Teams.

```
GET /api/v2/team
GET /api/v2/team/{id}/memberships
GET /api/v2/roles
```